The Mintlify plugin's skill activates automatically once a user asks Claude for help with any Mintlify task. Its listing in the Claude plugin marketplace suggests three prompts to try: "Update the quickstart guide based on this user feedback", "Set up a changelog", and "Use the mint CLI to get recent user comments and identify any pages to update."